`"multiagent": null` removes the advisor from a Claude Managed Agents (beta) agent on the older `coordinator` multiagent type when the advisor was the only entry in its `agents` list. On that type, the advisor (a model consulted mid-turn by the primary thread) is one of the list's entries. If the list holds other entries as well, the client sends the `multiagent` block again, still of type `coordinator`, with the advisor entry taken out of `agents`.